`tools: Read, Grep, Glob, Bash` does not make a Claude Code subagent read-only, because it can still change files through Bash:

```yaml
---
name: safe-researcher
description: Research agent with restricted capabilities
tools: Read, Grep, Glob, Bash
---
```

`disallowedTools: Write, Edit` removes just those two tools. A subagent defined that way keeps Bash, MCP tools, and the rest of its available tools.